Aaron Dignan, VP of Product & AI at Rocket Money, told Anthropic in a Q&A that different possibilities open up once Rowan starts taking action at scale. Rowan is Rocket Money's financial assistant, built on Claude and reached by text message. Dignan gave a hypothetical: if Rowan were going to call some company's line 30,000 times a day, at some point the best move would be to agree to handle those requests at the API layer and do the work programmatically on behalf of users.